An engineer at a telehealth company, whose Claude API organization has HIPAA readiness enabled, tests new features by sending a request and seeing whether it errors. Anything that returns normally goes on his approved list.

That test is unreliable. A Claude API feature that is not HIPAA eligible remains outside HIPAA readiness even when the request succeeds, so protected health information (PHI) must not be sent through it. Some non-eligible requests return a `400` error, and others pass.

Two features show the contrast. The browser use tool is not covered under HIPAA readiness, yet requests that include it are not blocked. Thinking titles are also ineligible, and a HIPAA-enabled organization that sends the `thinking-display-titles-2026-12-01` beta header gets a 400 error. The approved list should come from Anthropic's feature eligibility table.